**Q: So the "Ship Your First Managed Agent" scenario has three alerts going off at 2am. That means three separate bugs to find, all in one log file, yes?**

Not quite. The fictional incident in Anthropic's workshop has three pages (on-call alerts for inventory, checkout and cart) but only two root causes. There is also a decoy: errors that fix themselves.

The mock evidence is split as well. `app.log` holds 74,000 lines of JSON logs, which the agents grep in their sandbox, the cloud container they work in. The rest is in `metrics.json`, `deploys.json` and `diffs/`, which the agents get by calling custom tools. The handlers for those tools run on the user's machine, not in the cloud.